An empty project reference in the Claude Enterprise Compliance API's remote session list does not prove that the session never had a project. It usually means the session is not in a claude.ai project, but a session left behind when its project in the new projects experience was deleted can show `null` too. A populated reference starts with `claude_proj_`, or with `chan_` under the new projects experience. The field holding it is `claude_project_id`.